# Transition table for the Claude model × effort cost walk

This specification covers a search that lowers a Claude application's cost at equal or better quality, with an eval as the judge. Rows of the grid are model tiers and columns are effort levels, rising to the right. A cell passes when it clears the quality floor registered before round 1. The incumbent is the most recently promoted passing cell, and c* is its cost.

**Initial state:** low effort on the highest new-generation tier that is cost-plausible, with no incumbent yet.

| Event | Action | Guard |
|---|---|---|
| Pass at (tier k, effort e) | Set the incumbent and c*, discard the higher-effort cells of tier k, descend one tier | From now on, enter only cells projected under c* |
| Fail at (tier k, effort e) | Presume lower tiers also fail at e, raise effort on tier k | With an incumbent: projected under c*, one or two notches at most |
| Fail, then pass, on tier k | Optionally probe cells of tier k-1 | Projected under c* |
| Top row's low cell fails | Probe the low cell of the frontier tier above the grid before stopping | The top row's passing cells price near that tier; project it effort-matched |
| Nothing unprobed projects under c* | Stop and return the incumbent | The extension trigger in the previous line is quiet |

The presumption after a fail is tier monotonicity, which is an assumption. The notch cap exists because quality rises too weakly with effort to be chased far.

The third line is the overlap probe, a smaller model working hard against a smarter one barely trying, and the walk branches nowhere else. The fourth is the only upward move, and no other path brings back a tier that the cost-plausibility screen excluded by mistake.